Every tool call during an automated pull request review should have a clear purpose, according to the instructions in Anthropic's code-review plugin. Agents, and each subagent that gets launched, are to take for granted that their tools work, skip test calls and exploratory calls, and use a tool only when finishing the task depends on it. A todo list is to be written before the work begins. These rules are part of the `/code-review` command in anthropics/claude-plugins-official.